To move a Claude API integration off the Python-only legacy sandbox and gain Bash commands and file operations, find each request whose code execution tool definition has `"type": "code_execution_20250522"`. Replace that value with `"type": "code_execution_20250825"` or a later version. In the Python SDK, the upgraded argument to `client.messages.create` reads:

```python
tools=[{"type": "code_execution_20250825", "name": "code_execution"}]
```